Client credentials and tokens obtained from one authorization server cannot be presumed to work at a second one, even when the same Model Context Protocol (MCP) server advertises both. An MCP client MUST NOT make that assumption and MUST store this registration state separately per authorization server, as the 2026-07-28 MCP specification requires. The reason is that client identifiers belong uniquely to their issuer (RFC 6749 Section 2.2), and every server named in the `authorization_servers` field of the Protected Resource Metadata document operates as an independent OAuth 2.0 authorization server.